Anyone preparing to develop a contribution for Anthropic's collection of code and guides for building with Claude needs Python at version 3.11 or newer, plus a tool for installing packages. For that tool, uv is recommended, and pip is also accepted. These requirements appear under "Prerequisites" in the contributing guide of the Claude Cookbooks, the GitHub repository anthropics/claude-cookbooks.